A homemade lint rule at a fleet-maintenance software company flags any Anthropic tool type that doesn't end in eight digits. It has just failed the build on the entry that connects Claude to the company's parts-inventory MCP server, and a junior developer is hunting for the missing date.

There is none to find. The MCP connector, a server tool on the Claude API, uses the plain `type` string `mcp_toolset`. Most Anthropic tools carry a `_YYYYMMDD` suffix, but this one is not date-versioned.

Its version travels in the `anthropic-beta` header instead. The values are `mcp-client-2026-11-21`, `mcp-client-2026-09-15` and `mcp-client-2025-11-20`, and the request must use one that the developer's platform accepts. The fix is to exempt `mcp_toolset` from the lint rule and have the rule check for an `mcp-client-*` header whenever that type appears.